**Q: Beginner question! I opened a call with `.with_streaming_response`, printed a header, and now I just want the entire reply. Is it already loaded somewhere on the response?**

It isn't loaded yet. In the Anthropic Python SDK, `.with_streaming_response` leaves the body unread until you call a method that reads it. To fetch everything at once, use `.read()`, `.text()`, or `.json()`. To get the object that the method normally returns, such as the message from `messages.create()`, use `.parse()`:

```python
from anthropic import Anthropic

client = Anthropic()
with client.messages.with_streaming_response.create(
    max_tokens=1024,
    messages=[{"role": "user", "content": "Hello, Claude"}],
    model="claude-opus-5-6",
) as response:
    message = response.parse()
    print(message.content)
```

On the async client, open the block with `async with` and put `await` in front of whichever of the four methods you call, for example `message = await response.parse()`.